# Key, secret and session token compared in the Zoom Cobrowse SDK

The Cobrowse SDK skill of the Zoom plugin for Claude (`partner-built/zoom-plugin` in the `anthropics/knowledge-work-plugins` repository) documents three values whose names suggest credentials: a key, a secret and a session token. Its environment variables reference treats each one differently.

| Value | How it is listed | Purpose stated | Handling advice |
| --- | --- | --- | --- |
| `ZOOM_SDK_KEY` | Standard `.env` key, required | SDK identity | None stated |
| `ZOOM_SDK_SECRET` | Standard `.env` key, required | SDK auth signing | Keep server-side |
| `ZOOM_COBROWSE_SESSION_TOKEN` | Runtime-only value | None stated | Short-lived tokens that an implementation mints go in memory or cache only |

**Key against secret.** Both belong in the `.env` configuration, and both are marked as required. They differ in job, since the key identifies the SDK and the secret signs its authentication. Only the secret carries a note on placement, which reads: "Keep `ZOOM_SDK_SECRET` server-side."

**Secret against session token.** The secret is one of the standard `.env` keys. `ZOOM_COBROWSE_SESSION_TOKEN` is absent from that group and appears under a separate heading for runtime-only values. The storage advice attached to it is conditional: "If your implementation mints short-lived tokens, store them in memory/cache only." To mint a token is to generate it, so the advice applies to implementations that create such tokens themselves.

The two pieces of advice answer different questions. One says on which side of an application the signing secret stays, and the other says in what kind of storage a minted, short-lived token is held.